# Forum thread: "Which blocks am I supposed to answer?"

**Question.** I call the Claude API from the Python SDK with `claude-opus-5-6` and these tools:

```python
tools = [
    {"type": "web_fetch_20250910", "name": "web_fetch", "max_uses": 5},
    {
        "name": "run_command",
        "description": "Run a shell command on this computer and return its output.",
        "input_schema": {
            "type": "object",
            "properties": {"command": {"type": "string"}},
            "required": ["command"],
        },
    },
]
```

One response had a `server_tool_use` block without a result, plus a `tool_use` block. I assumed the server was still busy, sent "please continue" as my next message, and got "`tool_use` ids were found without `tool_result` blocks immediately after: toolu_...". What went wrong?

**Answer.** Your array is fine. The entry with a versioned `type` and a `name` is a server tool that the API runs. The entry with `name`, `description` and `input_schema` is a client tool that you run. They can share one list.

The error is about the client call. Your message had no `tool_result` blocks at all. Answering only some of the `tool_use` IDs, or placing content in front of the results, produces the same error.

Build results for `tool_use` blocks alone, where `output` stands for what your tool returned:

```python
tool_results = [
    {"type": "tool_result", "tool_use_id": block.id, "content": output}
    for block in response.content
    if block.type == "tool_use"
]
```

That condition passes over the `server_tool_use` block, which is not yours to answer.

An unrun server call does not tell you how to proceed, but `stop_reason` does. With `tool_use`, as in your case, return the response followed by a user message containing only `tool_results`. With `pause_turn`, re-send the assistant content unmodified (or use the resumption token if you enabled Resumable Messages, which is in beta). On both routes the pending fetch runs when the next request begins.